Every failed submission of a bulk Claude job shows up in Rafael's operations log as just "400" or "429", and his on-call team cannot tell one cause from another. He wants the alerts to say more.

The beta Create a Message Batch endpoint (`POST /v1/messages/batches`) puts a specific code in `error.details.error_code` of the response body for certain failures. Logging that value next to the HTTP status separates them:

| `error_code` | HTTP status |
|---|---|
| `claude_code_key_creator_not_member` | 400 |
| `cmek_key_disabled` | 400 |
| `organization_on_hold` | 400 |
| `workspace_human_review_disabled` | 400 |
| `linked_billing_required` | 403 |
| `enforced_spend_limit_reached` | 429 |

Four codes share status 400, so the status alone cannot identify them. The endpoint, like any method of the Claude API, can also return the general HTTP errors, so Rafael's handler needs a default branch for responses outside this table.